**Question:** I've heard that Claude on Microsoft's cloud exposes only a trimmed-down API and that Anthropic invoices you separately. True?

**Answer:** Neither part matches what launched. Claude in Microsoft Foundry arrived on November 18, 2025 to bring Claude models to Azure customers, and it came with Azure billing, so charges went through Azure. Authentication used OAuth. As for the API surface, the launch gave access to the full Messages API, including tool use, extended thinking and prompt caching. Beta status can still differ by platform for individual features: when structured outputs left beta on the Claude API on January 29, 2026, they remained in beta on Microsoft Foundry.